**Comparing the CLI skills and the configuration skills in the Codacy plugin**

Four skills in the Codacy plugin for Claude Code fall into two pairs with similar names. One pair uses Codacy command-line interfaces (CLIs), and the other pair adjusts Codacy configuration.

*The CLI pair.* The codacy-analysis-cli skill uses the Codacy Analysis CLI to run local static analysis, which means examining code without running it. Its target can be a repository or specific files. The skill handles installation, initialization, dependency management, dry-runs, and analysis with JSON output. By contrast, codacy-cloud-cli uses the Codacy Cloud CLI to run queries on Codacy Cloud. It can query repositories, issues, security findings, pull requests, tools and patterns. Its description calls for using it whenever the user mentions Codacy or asks about code quality metrics.

*The configuration pair.* Both of these skills adjust tools and patterns, but they start from different places.

| | configure-codacy | configure-codacy-cloud |
|---|---|---|
| Purpose | It tailors Codacy configuration to a project. | It tunes the configuration of an existing Codacy Cloud repository. |
| Starting step | It discovers the project's stack. | It imports the current config. |
| Tools and patterns | It enables the right ones. | It suggests higher-signal ones. |
| Analysis | It runs analysis. | It reanalyzes. |

The configure-codacy skill also reduces noise, for example by disabling irrelevant or noisy patterns. The configure-codacy-cloud skill does its tuning directly on the cloud, without local analysis.